**Q: First time dealing with HIPAA readiness for Claude in Microsoft Foundry. Where's the document that spells out what's required and which features are included?**

Look for the HIPAA Implementation Guide at https://trust.anthropic.com/resources. It sets out the requirements for HIPAA readiness and the features that the arrangement covers. HIPAA readiness is the arrangement for organizations handling protected health information (PHI), and Claude in Microsoft Foundry is an eligible service for it.

Eligibility depends on a Business Associate Agreement (BAA) with Anthropic, the HIPAA configuration enabled on your Azure subscription, and a BAA with Microsoft if the deployment is hosted on Azure. One exclusion to know now: Claude Code through Foundry isn't covered, so keep PHI out of it.